A Claude API tool definition has `name`, `description`, and `input_schema` as top-level properties. To make Claude's arguments conform to the JSON Schema in `input_schema`, add one more property at that same level, as a sibling of the other three: `"strict": true`. Doing so turns on strict tool use for the tool. In a Python `tools` list the entry looks like this:

```python
{
    "name": "get_weather",
    "description": "Get the current weather in a given location",
    "strict": True,
    "input_schema": {
        "type": "object",
        "properties": {"location": {"type": "string"}},
        "required": ["location"],
        "additionalProperties": False,
    },
}
```